Denied permissions or an insecure context are the suspects when a Zoom Probe SDK integration yields no media diagnostics. If it is the video diagnostics that fail, the things to examine are a renderer/target mismatch and an unsupported renderer type. These two symptom-to-cause pairings open step 7, the Fast Decision Tree, of the Probe SDK 5-Minute Preflight Runbook in the partner-built Zoom plugin of Anthropic's knowledge-work-plugins GitHub repository.